**`mid-conversation-output-config-2026-07-01`**

This beta header enables per-message effort changes. With it, you place a `role: "system"` message carrying `output_config.effort` inside `messages`, and the new effort applies to later turns while the prompt cache is preserved. The beta opened on the Claude API on September 1, 2026 for Claude Fable 5.1, Claude Mythos 5.1, and Claude Opus 5. Two days later, on September 3, 2026, Google Cloud gained it for those three models, using the identical header.